**Fetching only the most recent plugin version**

Because lists in the Plugins API for Claude Enterprise put the newest item first, asking for a single row of a plugin's version history returns the latest upload:

```
GET /v1/organizations/plugins/{plugin_id}/versions?limit=1
```

One is the smallest page size allowed, and leaving the size unset gives 20. Versions and marketplaces can be read 1,000 at a time, whereas plugins, shares, and installation settings stop at 100. The parameter controlling this is `limit`.